**The JWT bearer grant in a Claude Tag authorization server connection**

The JWT bearer grant (RFC 7523) is the request Claude sends when it trades its short-lived identity token for an access token from an OAuth 2.0 authorization server you run and have connected to Claude Tag. It reaches your token endpoint as an HTTPS `POST` with `Content-Type: application/x-www-form-urlencoded` and `Accept: application/json`. The form body is:

```text
grant_type=urn:ietf:params:oauth:grant-type:jwt-bearer&assertion=<identity token>[&resource=<resource>][&scope=<scopes>]
```

The bracketed fields are conditional. Claude includes `resource` (RFC 8707) and `scope` only when they were set at the time the server was connected.